**Claude Code's Chrome integration**

The Chrome integration is the best option in Claude Code for debugging live web applications. It connects Claude Code, Anthropic's agentic coding tool, to browser workflows. The browser is one of three kinds of workflow, together with CI/CD and chat, that Claude Code integrates with beyond its Terminal, VS Code, JetBrains, Desktop, and Web surfaces.